# Worked example: plugins left behind by a former member

An administrator of a Claude Enterprise organization wants to retire a plugin that a former employee built in claude.ai and shared with several colleagues. She works with the Plugins API (not offered to Claude Console organizations or those with HIPAA readiness enabled) and an Enterprise Admin API key.

She finds the plugin with `GET /v1/organizations/plugins`, filtering by `owner_user_id`, which still matches after a member leaves.

Her first idea is to hide the plugin for a month and see who misses it. The API does not allow that for member-owned plugins: the only way to withhold one is to delete it, and that is possible only in a `manual` marketplace. This plugin's marketplace is `manual`, so `DELETE /v1/organizations/plugins/{plugin_id}` would succeed even though the owner has left. Had it been in a marketplace synchronized from Git, the request would return `400`, and the remedy would be removing the plugin from the repository or removing the marketplace in claude.ai.

Next she considers the consequences. As soon as the delete returns, the plugin vanishes from every read and nobody is served it. Its shares are withdrawn, so the colleagues lose it, and a member-owned plugin disappears for its owner too. (For an organization-owned plugin, the installation settings are what get removed alongside it.) She reads `GET /v1/organizations/plugins/{plugin_id}/shares` to see whom to warn.

Could the nightly pipeline script do the deletion? It should not. That script deletes a plugin as its own only when `created_by`, on the plugin and on each version across every page of the version list, is an `api_actor` holding one of the pipeline's `api_key_id` values. Anything else, `null` among them, stops it. This plugin came from claude.ai rather than the pipeline, so she makes the decision and runs the delete herself.